**Helping users understand an MCP prompt**

Users of an MCP server need to understand what each prompt, or ready-made instruction template, does. A name like "format" says little alone, whereas "Rewrites the contents of the document in Markdown format." states the outcome plainly. That explanatory sentence is the prompt's description, set in Python through the `description` argument of `@mcp.prompt()`, and each prompt on the server should have a clear one.